Launch is set for Monday at an online tutoring marketplace. The prompt that sorts parent and tutor messages reads well, a colleague approved the wording, and the developer is treating that approval as the final check.

Reading a prompt says little about how it performs. Anthropic's guidance for ticket routing on the Claude API is that it's hard to know how well a prompt works without deploying it in a test production setting and running evaluations, and that prompts often need testing and optimization before they are production ready. The developer wraps the call to `claude-haiku-5-5` in a classification function and deploys it in a test setting. Next come prepared test cases, each pairing a ticket with its actual category. The results are then judged against success criteria and thresholds set beforehand, for example 95 percent accuracy out of 100 tests.